A `rejected` status in `programs.efs.status` (`Programs.Efs.Status` in C# and Go) covers two situations for a customer's user profile: Enterprise Frontier Safeguards (EFS) was declined, or it was withdrawn. The platform's response is the same in both, which is to treat the customer as a customer without EFS. Marking the user profile as eligible a second time leaves the status as it is.